Tomás, an analyst, receives quarterly numbers from three companies in three forms: one spreadsheet, one PDF and one comma-separated export. He would like to avoid converting them all by hand before starting a review.

All three formats are covered by the first step of the portfolio-monitoring skill in Anthropic's anthropics/financial-services repository. That step, ingestion, has Claude accept a portfolio company's financial package as an Excel workbook, PDF or CSV. From the package Claude is told to extract six key financials: revenue, EBITDA, cash balance, debt outstanding, capex and working capital.

The step then has Claude identify the reporting period and compare it with two references, the prior period and the budget or plan. Tomás should include each company's budget, since the skill tells Claude to ask for it whenever it is missing.